A grants coordinator at a food bank needs a report for a funder and has drafted a dozen rules for the AI: page limits, banned jargon, required headings. She suspects the rules still miss the point. Anthropic's article "Working with Claude Fable 5 in Claude Cowork" (July 16, 2026), written by Josefina Albert of its Education team, advises briefing Claude Fable 5 the way she would brief a colleague. That means saying who the report is for, when it is needed and what it has to accomplish.

She can keep her constraints, since "keep it under two pages and use plain language" is a fine instruction. But a constraint only tells Claude what not to do. Context tells Claude what the work is for, so it can make the right call in situations her rules didn't anticipate.